# Pre-flight checklist: swapping an Enterprise Admin API key in claude.ai

Use this list for a Claude Enterprise organization whose program needs access to that one organization. An Enterprise Admin API key is the credential such a program sends to the Admin API, and its scopes are the permissions that decide what it reaches.

**Before opening the browser**

- [ ] You hold the primary owner or organization owner role. An organization owner can select only Compliance API scopes; a primary owner can select any scope.
- [ ] Every scope the program uses is written down. Scopes are fixed at creation, and none can be added afterward.
- [ ] The secrets manager is open and ready.

**Creating the replacement**

- [ ] Open https://claude.ai/admin-settings/api-access, which is **API** under **Organization settings**, and find the **Keys** section.
- [ ] Click **Create key**, name it, select each scope on your list, and click **Create**.
- [ ] Copy the secret, which begins `sk-ant-api01-`, into the secrets manager right away. claude.ai displays it in full one time only.

**Checking the program**

- [ ] The program now sends the new key, as `Authorization: Bearer <credential>` or in the `x-api-key` header.
- [ ] Its calls succeed. If one returns `403 Forbidden`, read the error message: when a missing scope is the cause, the message names the scopes that endpoint accepts. Fixing that takes another new key.

**Cleaning up**

- [ ] Return to the same API settings page where the new key was made and delete the old key there.

A Console Admin API key, used by a Claude Console organization, is deleted elsewhere, at https://platform.claude.com/keys/admin-keys.